**Our runners already have their own Claude Code and Bun binaries. Can the Claude Code Base Action use those? And can it cache Node dependencies?**

It can do all three. In the Claude Code Base Action (`anthropics/claude-code-base-action`), `path_to_claude_code_executable` points the action at a custom Claude Code executable. Pay attention to the form of the value: a name that contains no slash is looked up on `PATH` only. For Bun, `path_to_bun_executable` takes the path to a custom Bun executable. Both path inputs are optional and default to an empty string.

Caching is controlled by `use_node_cache`, which enables Node.js dependency caching for projects with lock files. Its default is `'false'`, so caching stays off until you enable it.